Terraform state for the Anthropic provider, which is in beta, keeps three kinds of Managed Agents content in plain text: system prompts, memory content and inline skill files. Anyone able to read the state can read those values. For that reason, the state should be stored in a backend that is both encrypted and access-controlled.